**Default time limits of the Anthropic Java SDK, by request type**

The default time limits in the Anthropic Java SDK depend on whether a Claude API request is streamed:

| Request type | Default limit |
|---|---|
| Non-streaming request | Times out after 10 minutes |
| Stream that has started | Fails after 5 minutes with no data |

The two measure different things. The first applies to a non-streaming call, while the second counts how long a running stream has gone without delivering any data. Both are defaults that a custom `timeout` setting can change.